**Answers in the plugin-dev settings example are looked up by header name, like "Mode"?**

No, they're looked up by position. The example command create-settings-command.md, in the plugin-settings skill of Anthropic's plugin-dev toolkit, extracts values from the AskUserQuestion result using each question's index written as a string key:

```
answers["0"]: enabled (Yes/No)
answers["1"]: mode (Strict/Standard/Lenient)
```

So `answers["0"]` holds the reply to the first question, whether to enable the plugin for the project, and `answers["1"]` holds the reply to the second, the validation mode. The keys are the quoted strings "0" and "1", counting from zero, and the headers "Enable Plugin" and "Mode" aren't used for the lookup.